**Post-incident review: a cost forecast that ran low after a switch to Claude Mythos 5.1**

*Summary.* In this illustrative case, a document pipeline moved from Claude Sonnet 4.6 to Claude Mythos 5.1. Reported input token usage came in well above the forecast, although the prompts had not changed.

*Cause.* The forecast was built on token counts recorded for Claude Sonnet 4.6, a model that predates Claude Opus 4.7. Claude Mythos 5.1 splits text into tokens with the tokenizer introduced with Claude Opus 4.7, as do Claude Mythos 5, Claude Mythos 5.2, Claude Fable 5, Claude Fable 5.1 and Claude Fable 5.2. On these six models a prompt produces roughly 30 percent more tokens than on models before Claude Opus 4.7, and usage and billing follow that tokenizer's counts. Figures from the older model were therefore unsuitable for estimating either cost or context window fit.

*Contributing factor.* A script did call the Claude token counting endpoint, but still passed the old model ID. The endpoint counts under the tokenizer of whichever `model` it receives, so it kept reporting old-tokenizer numbers.

*Corrective action.* Because the exact increase depends on the content, the team measured it. The same request is counted under the current model and the target model, and the two `input_tokens` values are compared (Python SDK):

```python
client = anthropic.Anthropic()

for model_id in ("claude-sonnet-4-6", "claude-mythos-5-1"):
    response = client.messages.count_tokens(
        model=model_id,
        messages=[{"role": "user", "content": "Hello, Claude"}],
    )
    print(model_id, response.json())
```

Real pipeline prompts replace the placeholder message.

*Follow-up.* The script now reads the ID of the model that production uses. A later move among the six Fable and Mythos models listed above would leave a given prompt's count the same.